**Who in a Claude Enterprise organization can restrict access to the company network, and who ends up restricted?**

Owners and primary owners can set it up. A Claude Enterprise organization has an IP allowlist of its own (in beta), which permits access to the apps it covers only from specific IP ranges. The point is to blunt a stolen sign-in: an attacker who has a user's login finds it much harder to use.

Everyone in the organization falls under the list, and that includes the owners. The block is tied to your organization rather than to the person, so a blocked user can still sign in and work in other organizations or in a personal account.